The `page` query parameter on the Claude Compliance API's beta endpoint `GET /v1/compliance/organizations/{org_uuid}/user_preferences` takes the pagination token found in a previous response's `next_page` field and retrieves the next page of results. The token is an opaque string. Clients should not try to parse or interpret its contents, because the format may change without notice.

```bash
curl "https://api.anthropic.com/v1/compliance/organizations/$ORG_UUID/user_preferences?page=$NEXT_PAGE" \
    -H 'anthropic-version: 2026-10-21' \
    -H "Authorization: Bearer $ANTHROPIC_COMPLIANCE_API_KEY"
```